Audit preparation, data validation, and report generation are workflows that belong together for a finance team. Incident response, deployment workflows, and code review form a similar cluster for engineers. Proposal generation, pipeline reporting, and CRM operations are the matching set for salespeople. An enterprise that deploys Agent Skills can package the Skills for each cluster as one group, which yields the Finance, Engineering, and Sales examples of role-based bundles.